**Why Claude model names on Bedrock start with a prefix**

Most AWS regions refuse a `bedrock-runtime` request that identifies Claude by base model ID only. Amazon Bedrock returns HTTP 400 and reports that invoking that model ID with on-demand throughput isn't supported. Adding a prefix and a period in front of the base ID avoids this error. For Claude Opus 5.6, `anthropic.claude-opus-5-6` becomes `global.anthropic.claude-opus-5-6`. The longer string is called the inference profile ID, and it is the value to pass as the model.